**Which Activity Feed events tell me a Claude Enterprise plugin got a new upload, was rolled back, or was deleted?**

Three events on the Compliance API Activity Feed cover those cases:

- `claude_plugin_updated` is recorded when a new version is uploaded to a plugin that already exists.
- `claude_plugin_served_version_updated` is recorded when the served version, meaning the one members are given, changes. A rollback or a promotion is such a change.
- `claude_plugin_deleted` is recorded when a plugin is deleted on its own, either through the Plugins API or in claude.ai.

The words "on its own" matter for the last one. A plugin that disappears because its whole marketplace was deleted gets no per-plugin event.